**Get Tools and List Tools in the Schwab Advisor Services Connector**

The Schwab Advisor Services connector for Claude, which gives advisors read-only access to Schwab Advisor Center® information, lists 24 tools. Every tool name begins with the prefix `schwab-as-`. By the word that follows the prefix, the tools fall into nine get tools, fourteen list tools and one other tool, `schwab-as-diagnostic-ping`.

**Get tools (9)**

- `schwab-as-get-account-holders`
- `schwab-as-get-balances-detail`
- `schwab-as-get-move-money-activities`
- `schwab-as-get-object-status-events`
- `schwab-as-get-positions-detail`
- `schwab-as-get-standing-authorization-detail`
- `schwab-as-get-statuses`
- `schwab-as-get-tax-withholding-elections`
- `schwab-as-get-transaction-detail`

**List tools for accounts, holdings, alerts and inquiries (10)**

- `schwab-as-list-accounts`
- `schwab-as-list-master-accounts`
- `schwab-as-list-account-owners`
- `schwab-as-list-profiles`
- `schwab-as-list-balances`
- `schwab-as-list-positions`
- `schwab-as-list-rgl-transactions`
- `schwab-as-list-alerts`
- `schwab-as-list-alert-details`
- `schwab-as-list-client-inquiries`

**List tools for preferences and authorizations (4)**

- `schwab-as-list-costbasis-preferences`
- `schwab-as-list-document-preferences`
- `schwab-as-list-preferences-and-authorizations`
- `schwab-as-list-standing-authorizations`

Comparing the two families shows that some subjects appear in both. Balances have `schwab-as-list-balances` and `schwab-as-get-balances-detail`. Positions have `schwab-as-list-positions` and `schwab-as-get-positions-detail`. Standing authorizations have `schwab-as-list-standing-authorizations` and `schwab-as-get-standing-authorization-detail`, where the get tool's name uses the singular "authorization."

Alerts are named differently, since both alert tools belong to the list family: `schwab-as-list-alerts` and `schwab-as-list-alert-details`. Other subjects appear in one family only. Move money activities and tax withholding elections are named only among the get tools, while client inquiries, master accounts and profiles are named only among the list tools.